The slow-command reminder is text that asks Claude Opus 5.6 to make tests, builds, and scripts finish sooner. Its opening lines read:

```text
One of your commands was slow. From now on, make slow commands finish sooner.
```

An application calling the Claude API should send the reminder as a system message. Delivered that way in Anthropic's testing, it reduced average time by about 15 percent with similar quality and slightly higher cost. The same words placed in the system prompt helped less, at about 8 percent.